Coaches at a chain of climbing gyms use Claude through the company's Claude Enterprise organization, and the operations team wants route-planning work kept inside one project. A developer proposes reading last week's chats and reminding anyone who strayed. The team lead would rather the stray request never got an answer, and also wants a monthly look at what was asked.

These are two jobs with two tools. Blocking belongs to Inference hooks: Anthropic sends each governed request to an AI security server, an HTTPS service that the organization or its security vendor operates, and a denied request never reaches the model. Project-scoped restrictions are one kind of rule that such a server can enforce. The monthly look belongs to the Compliance API, which audits what occurred afterward. Inference hooks are limited to Claude Enterprise organizations; Claude Platform organizations, which have API access through the Platform, are out of scope.